Two freelance web developers share an office. Marcus set up a new laptop last week and found the redesigned chat panel already showing in his coding assistant, while Ines, who has had the extension far longer, had to switch it on herself. They wanted to know why.

The redesign is New Look, which covers the chat panel and sessions list in the Claude Code extension for VS Code. New Look is on by default for people who first installed version 2.1.339 or later of the extension in desktop VS Code. Marcus's first install met that condition. Ines first installed an earlier version, so the default does not cover her. She enables it by checking New Look (`claudeCode.newLook`) on the User tab of VS Code settings and reloading the window, and Marcus can use the same setting to turn it off.